An accounting-software vendor has a rack of Windows servers and would like its invoice-matching agent to run there, remembering each client's quirks between jobs.

The remembering is what memory stores in Claude Managed Agents do (beta on the Claude API), but those servers can't host the worker for them. On a self-hosted environment, the worker is the vendor's own process that downloads each store into the sandbox and syncs changes back. It needs a POSIX filesystem. Windows hosts are not supported, because the worker requires `O_NOFOLLOW` when it opens memory files.

The vendor should run the worker on a host with a POSIX filesystem, preferably a case-sensitive one as Anthropic recommends, with a writable `/mnt/memory` directory. The worker itself is `ant` CLI 1.33.0 or later, or `EnvironmentWorker` from the Python, TypeScript, or Go SDK.